**Q: My MCP server is a thin layer over our CI/CD pipeline API. Is that the sort of thing tasks were meant for?**

Yes, it is one of the cases named in the proposal. SEP-1686 (created 2025-10-20), which introduced tasks to the Model Context Protocol (MCP), called the problem particularly relevant for servers that abstract existing workflow-based APIs. Its examples were AWS Step Functions, Workflows for Google Cloud, and APIs representing CI/CD pipelines, among other applications.

At the time, MCP clients could neither explicitly request a tool call's status nor retrieve its result after completion. Tasks were proposed to allow both through a task ID. SEP-1686 is a historical record of the experimental `2025-11-25` feature, so implement against the current MCP specification.